**Tools from remote MCP servers**

Remote MCP servers give Claude tools that it can invoke during a conversation. The server's developer defines what those tools do, which can include reading data from connected applications, creating, modifying or deleting data in them, and taking actions on the user's behalf. Claude can access only the resources that the user has given the server permission to access. Users of custom connectors should nonetheless stay aware of Claude's actions and make sure they have no destructive or unintended effects.